**Q: Does the eval-audit-and-sweep skill include sample code for measuring one model configuration in a sweep? How does it work out cost?**

Yes. The skill's `sweep.md` reference, from Anthropic's "Picking the Right Model" Code with Claude workshop in anthropics/cwc-workshops, gives an example wrapper called `run_cell`, to be adapted to your framework rather than copied verbatim. A cell is one combination of model, thinking setting and effort level. The wrapper times each example with `time.monotonic()`, adds up input and output tokens, and counts the passes that the judge returns. Cost is the token count in millions multiplied by the input price (`price[0]`) and the output price (`price[1]`). The measuring part looks like this:

```python
import time

def run_cell(model, thinking, effort, examples, run_one, judge, price):
    passes, in_tok, out_tok, secs = 0, 0, 0, 0.0
    lats = []
    for ex in examples:
        t0 = time.monotonic()
        pred, usage = run_one(ex, model=model, thinking=thinking, effort=effort)
        dt = time.monotonic() - t0
        secs += dt; lats.append(dt)
        in_tok += usage.input_tokens
        out_tok += usage.output_tokens
        passes += judge(pred, ex.expected)
    cost = in_tok / 1e6 * price[0] + out_tok / 1e6 * price[1]
```